Nobody on the knitting-pattern assistant's team remembers who last confirmed that its long stitch glossary is reused between Claude API calls. Someone glanced at a log during setup, and that was the whole check. They want a build to fail when reuse breaks.

An integration test on prompt caching does this. It sends the same request twice and asserts that the second response was served partly from cache, which `cache_read_input_tokens` in `usage` reports. In Python, with `send_request` standing for the team's own function that builds the prompt and calls the API:

```python
send_request()
response = send_request()
assert response.usage.cache_read_input_tokens > 0
```

Monitoring the `usage` fields serves the same purpose. Either standing check beats a one-time look at setup, because broken caching produces no error and shows up only as a higher bill.